**Why would a session with many agents need a budget?**

Consider translating a product catalog into several languages with a team of Claude agents, where the work spreads out over many entries and proceeds one phase after another. Tokens are spent by each of those agents, not only by one, and for that reason the session has to be given a budget. The beta Claude Managed Agents product offers this arrangement, many agents handling a job's pieces in phases, under the name dynamic workflows.